**When a cloud thread is missing committed skills**

If a cloud thread in a Claude Code project lacks the skills, agents, or commands committed to its repositories, check its start date. Threads begun before October 1, 2026 don't load them. Neither do threads begun before December 8, 2026 when a repository's name has a leading dot, apart from `.github` and `.permissions`. Asking Claude for a new thread fixes both situations. A self-hosted environment is a further exception. Normally these items load from `.claude/` in all project repositories. Projects are in public beta for Pro, Max, Ultra, Team, and Enterprise.